**Q: Session length for the Claude Security role on Bedrock?**

Four hours, or six if you use the scheduled scan sample. Two settings are involved when the Claude Security plugin's GitHub Action runs on Amazon Bedrock. One is the IAM role's maximum session duration, set in AWS to 4 hours, or to 6 hours for the scheduled sample. The other is `role-duration-seconds` on the `aws-actions/configure-aws-credentials@v4` step, which is `14400` in the sample and `21600` in the scheduled workflow that scans the whole repository.

```yaml
          # In the scheduled workflow: 21600.
          role-duration-seconds: 14400
```